`effort` set to `medium` is the suggested default for computer use on Claude Sonnet 4.6 and Claude Opus 4.6. These models use the `computer_20251124` tool version, which requires a beta header. Anthropic's internal benchmarking found that `medium` gives the best accuracy-to-cost ratio on them. It also suggests avoiding `max`, which adds token cost without improving accuracy on UI tasks.